**Two beta headers mention memory stores. How do they relate?**

*I see `managed-agents-2026-04-01` in older code and `agent-memory-2026-07-22` in newer code.*

The newer one supersedes the older one on memory store endpoints. A July 2, 2026 release note for Claude Managed Agents set out three rules:

1. On memory store endpoints, `agent-memory-2026-07-22` replaced `managed-agents-2026-04-01`.
2. A request that carries both headers returns a `400` error, so send only one.
3. On July 22, 2026, `managed-agents-2026-04-01` would adopt the same behavior for listing memories (`GET /v1/memory_stores/{memory_store_id}/memories`).

That shared list behavior means a stable, server-defined order with `order_by` and `order` ignored, `depth` limited to `0`, `1`, or omitted, and a `path_prefix` that ends with `/` and matches whole path segments.